An in-house lawyer learns that the bankers' draft of her company's sale document is nearly finished. She asks what role she and the executives should play before it goes out to buyers, and how customer details will be treated.

The cim-builder skill in Anthropic's Investment Banking plugin (anthropics/financial-services repository) covers these points for a Confidential Information Memorandum (CIM). Its drafting guidelines tell Claude to include a disclaimer page and to anonymize sensitive customer data unless the seller approves. Anonymizing is thus the default, and the choice to depart from it rests with her company as the seller.

The skill's notes add two human checks. The drafters should work with legal on the confidentiality disclaimer and any regulatory disclosures, which is her part. Management should also review the CIM for factual accuracy before distribution, which is the executives' part.